Marathon organisers get hundreds of questions about race rules. Their Go backend should let Claude search the rule documents as often as needed and return one finished reply, without a hand-written back-and-forth.

The Go SDK's tool runner (beta) fits: it runs tools when Claude calls them and handles the request/response cycle. Define the tool with a name, a description and a handler function, and check the error. Pass the tool to `NewToolRunner`, then call `RunToCompletion` for the final message.

```go
client := anthropic.NewClient()
ctx := context.Background()

searchDocuments, err := toolrunner.NewBetaToolFromJSONSchema(
	"search_documents",
	"Search documents for relevant information.",
	handler,
)
if err != nil {
	log.Fatal(err)
}

runner := client.Beta.Messages.NewToolRunner(
	[]anthropic.BetaTool{searchDocuments},
	anthropic.BetaToolRunnerParams{
		BetaMessageNewParams: anthropic.BetaMessageNewParams{
			Model:     anthropic.ModelClaudeOpus5_6,
			MaxTokens: 1024,
			Messages: []anthropic.BetaMessageParam{
				anthropic.NewBetaUserMessage(anthropic.NewBetaTextBlock(
					"Are headphones allowed on the course?",
				)),
			},
		},
	},
)

finalMessage, err := runner.RunToCompletion(ctx)
if err != nil {
	log.Fatal(err)
}
fmt.Println(finalMessage)
```

`handler` takes a context and a typed input, and returns `anthropic.BetaToolResultBlockParamContentUnion` and an error.